A job queue at a textbook-errata service sends file corrections to different Claude models depending on each publisher's plan. The developer needs a list of model IDs that the queue may route these jobs to.

The jobs rely on Claude Platform's text editor tool (`str_replace_based_edit_tool`), which lets Claude view, create and edit text files through the Messages API. These Opus, Sonnet and Haiku models support it:

- Opus: `claude-opus-5-6`, `claude-opus-5-5`, `claude-opus-5`, `claude-opus-4-8`, `claude-opus-4-7`, `claude-opus-4-6`, `claude-opus-4-5-20251101`
- Sonnet: `claude-sonnet-5-6`, `claude-sonnet-5-5`, `claude-sonnet-5`, `claude-sonnet-4-6`
- Haiku: `claude-haiku-5-5`, `claude-haiku-4-5-20251001`

Two IDs end in a date, `claude-opus-4-5-20251101` and `claude-haiku-4-5-20251001`, and the developer copies them in full. Several Fable and Mythos models support the tool as well. The queue puts the chosen ID in `model` and adds the tool entry to `tools`.